**Expecting more edits on resume and seeing none**

A developer resumes a paused Claude turn, expects additional edits to the context, and finds only the ones made before. That matches the platform's design when no server tool result has appeared, because such a result is the only point after which new edits are made. Otherwise the earlier edits are simply repeated. The behavior comes from combining context editing with a Resumable Messages (beta) request that carries an `available` token.